**Briefing: Subtext's Capture, Coverage, Controls and Terms**

**Subject.** Subtext is a session replay product for AI agents, offered as a connector in the Claude marketplace. The evaluative words quoted here are those of its listing.

**Where the data comes from.** Fullstory provides the session capture, which the listing calls "best-in-class." Four elements are named: Fullcapture behavior, pixel-perfect screenshots on demand, DOM diffs (comparisons of a page's document structure), and windowed console and network context. Further detail is in the Subtext documentation at https://subtext.fullstory.com/docs/introduction.

**How much is captured.** Subtext records every session and does not sample, meaning that it does not limit itself to a share of sessions. The stated aim is never to miss a critical user experience or bug report. Review is selective even though capture is not: agents look at the sessions that matter most. The listing calls the product "cost-effective" on this basis.

**Privacy tooling.** Nine tools in the connector carry the `privacy-` prefix. Five are `privacy-create`, `privacy-delete`, `privacy-list`, `privacy-promote` and `privacy-propose`. Two have URL in their names, `privacy-url-list` and `privacy-url-create`, and two have network in theirs, `privacy-network-list` and `privacy-network-create`.

**Compatibility.** Any agent compatible with MCP (Model Context Protocol) can use Subtext, and Claude Code is the one that the listing names. The division of labor is that the user brings the agent harness, the software in which the agent runs, while Subtext contributes the session context.

**Commercial terms.** Subtext offers a code-first install and self-serve signup. Pricing is usage-based, and a free tier, described by the listing as "generous," is available.